**A change that a Terraform plan misses in a coordinator's agent list**

A Terraform plan stays silent when someone working outside Terraform swaps a coordinator's self-reference for a different agent. The entry affected is `self`, an attribute-free block that allows recursive self-invocation. It is one of three optional blocks an entry can hold, alongside `advisor` and `agent`. All three are defined for entries of `multiagent.coordinator.agents` in the Anthropic Terraform provider's `anthropic_beta_agent` resource for Claude Managed Agents.

```terraform
multiagent = {
  coordinator = {
    agents = [
      { self = {} },
      { agent = { id = anthropic_beta_agent.worker.id } }
    ]
  }
}
```